An intern at a ticketing startup notices a campaign burning money on a Friday evening. She asks her manager whether the analytics plugin they use in Claude can simply pause it.

It cannot. Adspirer Marketing Analytics & Attribution is, in the words of its Claude marketplace listing, "Read-only by design." The connector can read and analyze advertising and analytics data, but it "cannot create, modify, pause or spend anything." It can help her see that spend isn't converting, yet stopping the campaign lies outside what it does.

For campaign execution, the listing directs users to three other Adspirer offerings: Adspirer Search Ads, Social Ads or Retail Media Ads. The analytics plugin handles the reporting and diagnosis, and changes to live campaigns go through one of those three.